`OrderLookupAgent` is an example class in Anthropic's January 23, 2026 article "Building multi-agent systems: When and how to use them," used to show context isolation. It builds its own `messages` list, makes its own `client.messages.create` call with model `claude-sonnet-5-5` and an order-details tool, and returns only an extracted summary.

```python
class OrderLookupAgent:
    def lookup_order(self, order_id: str) -> dict:
        # Separate agent with its own context
        messages = [
            {"role": "user", "content": f"Get essential details for order {order_id}"}
        ]
        response = client.messages.create(
            model="claude-sonnet-5-5",
            max_tokens=1024,
            messages=messages,
            tools=[get_order_details_tool]
        )
        # Returns only essential information
        return extract_summary(response)
```

The example `SupportAgent` class then places the order's status and purchase date in its prompt instead of the full history:

```python
order_summary = OrderLookupAgent().lookup_order(order_id)
# Inject compact summary, not full context
context = f"Order {order_id}: {order_summary['status']}, purchased {order_summary['date']}"
```